**Besides the usual HTTP errors, is there any specific error code I should handle when setting a Claude plugin's installation setting?**

One is listed for this endpoint: `sandbox_egress_restricted`, returned with HTTP status 403. Set Plugin Installation Setting (`POST /v1/organizations/plugins/{plugin_id}/installation_settings/{target}`), in the Claude Plugins API for Claude Enterprise organizations, puts that code in the response body at `error.details.error_code`, so read that field to recognize it when a 403 arrives. The general HTTP errors can also be returned, as they can for any method, so your handler should cover those alongside this endpoint-specific code.